**Q: I need to document our warehouse tables so an LLM analytics agent can find the right ones. Has Anthropic shared a layout for that?**

Yes. Anthropic's June 3, 2026 article "How Anthropic enables self-service data analytics with Claude" includes a template for per-domain reference docs written for retrieval by an LLM. The doc is titled "[Domain] Tables" and has six sections:

```
# [Domain] Tables

## Quick Reference
### Business Context — [what this domain means in plain words]
### Entity Grain — [what one row represents]
### Standard Hygiene Filter — [the filter every query in this domain applies]

## Dimensions
## Key Tables
## Gotchas
## Best Practices / Common Query Patterns
## Cross-References
```

Dimensions explains how key dimensions are encoded and how one concept is named differently across tables. Best Practices / Common Query Patterns holds default choices, standard cuts and worked patterns where the exact query form is the hard part.